**The `claude update` command and missing analytics users**

`claude update` manually updates Claude Code:

```
claude update
```

The command is useful when a specific user does not appear in Claude Code usage analytics, the reports that show how a Team, Enterprise or Claude Console organization uses Claude Code. The missing user should bring Claude Code up to the most recent version, running this command if a manual update is needed. The reason is that version 2.0.28 is the first Claude Code version to support usage analytics.